Customers of a 3D-printing shop upload models to a chat agent built on the Claude API. The agent's custom slicing tool needs about 5 minutes per model, and the chat goes silent every time Claude calls it.

Async tools address this symptom, since they are meant for custom tools that take minutes. The shop's application answers the slicing call right away, then sends the tool's result once the slicer is done.

Before starting, the developer should confirm three things. The model must be one that supports async tools. The shop needs a tool loop of its own, meaning its code executes Claude's tool calls and sends back the results. If requests go through the SDK or the CLI, that should be the latest version. The developer should also review the other API features that the agent uses, because some have limits with async tools or aren't available.